**Q: We already use Express for our Node services. How do I plug Zoom RTMS webhooks into an Express route?**

Use `rtms.createWebhookHandler` from the `@zoom/rtms` SDK. The Zoom plugin's RTMS SDK quickstart enables JSON parsing with `app.use(express.json())` and mounts the SDK's handler on a POST route:

```javascript
import rtms from "@zoom/rtms";
import express from "express";

const app = express();
app.use(express.json());

const RTMS_EVENTS = ["meeting.rtms_started", "webinar.rtms_started", "session.rtms_started"];

app.post('/webhook', rtms.createWebhookHandler(({ event, payload }) => {
  if (!RTMS_EVENTS.includes(event)) return;

  const client = new rtms.Client();

  client.onTranscriptData((data, timestamp, metadata) => {
    console.log(`${metadata.userName}: ${data.toString('utf8')}`);
  });

  client.join(payload);
}, '/webhook'));

app.listen(3000, () => {
  console.log('Server running on port 3000');
});
```

The path `'/webhook'` appears twice: once for `app.post` and once as the second argument to `createWebhookHandler`. The callback ignores anything other than the three RTMS started events, creates a `new rtms.Client()`, registers `onTranscriptData` and then joins with `client.join(payload)`.